**My policy for Claude Platform on AWS has `ListBatchInference` in it. Is that spelled right, and what else controls batches once they exist?**

The list action is plural: `ListBatchInferences`, which authorizes `GET /v1/messages/batches`. The other three IAM actions for existing message batches are singular. `CancelBatchInference` authorizes `POST /v1/messages/batches/{id}/cancel`, and `DeleteBatchInference` authorizes `DELETE /v1/messages/batches/{id}`.

`GetBatchInference` covers two routes: `GET /v1/messages/batches/{id}` for the batch's metadata and `GET /v1/messages/batches/{id}/results` for its output. Anyone granted it in order to inspect a batch can download the results too. Creating a batch is a separate action, `CreateBatchInference`.